The default model, the effort caps and the spend review cadence in Claude Enterprise are all adjustable after the initial decision. An effort cap limits the effort level that a role can use. Admins are expected to tune all three as usage and cost data comes in, and each change applies from the point at which it is made.